After selling an old laptop, a guitarist signed out of Claude everywhere. Later, a chord-library app that she enters with her Claude account asked her to log in again, and she filed a bug insisting that she never removed the app.

Her account fits a known cause. For an app that uses Sign in with Claude (beta), a user clicking **Log out of all devices** on claude.ai can make the app's token refresh fail with `invalid_grant`. Unlinking the app, or refreshing with an expired or replaced refresh token, gives that error too.

The developer's response is the same in each case: treat the user as signed out and send her to sign in again with offline access, which lets the app keep its access. If the app stores tokens on each device, she should start that sign-in herself, because it ends her tokens on other devices.